"A benchmark named in order to reject it is still the number that gets used." That reasoning explains why, when a plant has no downtime rate on file, a question about the cost of a stoppage is answered in minutes and hours only, with no typical figure, range or counterexample in dollars per hour. The reply says the rate is unset and points to `MFG_DOWNTIME_COST_PER_HOUR` or the plant profile, reached by saying "update our downtime cost." The rule is part of the breakdown-diagnosis skill in Anthropic's Claude for Manufacturing plugin.